**Asking Claude to stay in bounds isn't enforcement**

Writing a restriction into a system prompt, and doing nothing else, leaves an offering's classification where it was. To claim that customers can't instruct Claude in their own words, or can't get back whatever they ask for, your product has to enforce that limit itself. Only then is the offering non-promptable (limited on instructions, output, or both) instead of promptable (open-ended on both). The means of enforcement that Claude Platform's classification calls for are guardrails.